A slide deck or similar artifact in Claude Desktop could include video from YouTube, Vimeo, Loom, or Google Drive after v20.3155.1 shipped on 2026-12-24 for third-party (3P) deployments. Each video loads directly from the site that hosts it. Videos don't appear under HIPAA or with `disableNonessentialServices`, and Claude for Government has them off by default. An administrator elsewhere who wants them gone sets `artifactsEmbeddedVideosEnabled` to `false`.